**Configuration travels with the toolset, credentials stay with the server entry**

When an MCP connector server joins a Claude Messages API conversation late (a beta feature), its details are split across two places. Where the server lives and how to authenticate, meaning the URL and the token, belong in a `mcp_servers` entry like the one below. The appended system message's `tool_addition` block carries neither; it only names the server. What the block does contain is an ordinary `mcp_toolset`, the same object you would otherwise declare in `tools`, with `default_config` and `configs` available as usual.

```json
{
  "type": "url",
  "url": "https://mcp.example.com/calendar",
  "name": "calendar",
  "authorization_token": "YOUR_TOKEN"
}
```